**The Job exists, but no runner appears**

A created Kubernetes Job does not prove that a runner is running. With self-hosted Claude Code runners behind the Agent Proxy, which is in public beta, Kubernetes can refuse the runner's pod, for instance under the `restricted` Pod Security Standard, while the Job still appears as created. When no runner comes up, look for the refusal in the events of the runners' namespace, filtered to the reason `FailedCreate`:

```bash
kubectl -n claude-runners get events --field-selector reason=FailedCreate
```